**Q: Does the Claude Messages API tell me where in the world a request was actually run? I couldn't spot a region field at the top level of the message.**

It's nested inside the `usage` object. In a response from POST `/v1/messages`, `usage.inference_geo` gives the geographic region where inference was performed for that request. It sits next to token counts such as `input_tokens` and `output_tokens`, in the object that reports billing and rate-limit usage.

The field's type is string or null, so your code should allow for a response in which no region value is present. It describes one request, so read it from each response that you want to track.